An empty side panel in a chat or task that arrived through a Claude Desktop zip file import is a known result of moving data between computers in Claude for Government. The fix is to stay in that chat or task and ask Claude to recreate the item. To keep a design or deck, export it before the move. The panel is blank because the export zip file doesn't include artifacts.